**The first few turns used adaptive thinking on Claude Haiku 5.5; now I've disabled it and need to fix a typo in turn two. How do I do that cleanly?**

Disabling thinking doesn't exempt the old blocks. Claude Haiku 5.5 still applies the prefix check, which verifies that the conversation before each replayed thinking block is unchanged, to blocks already in the history. In testing, an edited history sent with thinking disabled and only the beta header listed `thinking_mismatch_allowed`. You also can't fall back on `drop_block`, since that mode isn't available with `thinking: {"type": "disabled"}`. Two options remain. Leave turn two alone and keep the history append-only, or make the edit and remove the thinking blocks from turn two and every turn after it.